People who have Voyado Customer Engagement data and want to work with it in Claude can find a plugin for that purpose in the Claude marketplace. The plugin lets them access that data, analyze it and build with it. It carries the same name as the data it works with, appearing in the marketplace as Voyado Customer Engagement.